# The reach and side effects of Agent Proxy in Claude Tag

A domain entry in a Claude Tag Bundle has no force of its own. It takes effect through Agent Proxy, and only on requests that pass through it. Admins who manage entries with the Claude Tag API, a beta limited to Claude Enterprise organizations, need to know where the proxy is absent and what it changes when present.

## Where entries have no effect

In an Anthropic-hosted environment, GitHub API requests and Git operations on GitHub are governed by the set of repositories that Claude can use. Web search is outside network settings altogether, because it runs on Anthropic's servers. Neither is allowed or blocked by a domain entry.

An environment that you host adds a precondition. Its sessions must send their requests through an Agent Proxy, which can be a self-hosted one that you run. Otherwise domain entries don't apply.

## What the proxy changes

Requests to the hosts named in an allow entry are decrypted by Agent Proxy. A tool that presents a client certificate or pins the server's certificate can therefore fail. For some Anthropic and GitHub hosts, such as `ghcr.io`, an `Authorization` header that Claude set itself is removed as well.

A block entry limited to some methods or paths also brings decryption. Agent Proxy decrypts requests to the unblocked remainder of the host, so some tools can fail there too. Such a partial block is also the weaker control, since a service might expose the same action through another method or path. Both drawbacks favor blocking the whole host when that is possible.